A client outside your organization reports that the artifact link you sent from Claude won't open, although an owner has turned on External sharing. On Team and Enterprise plans, check how the link was created. Legacy artifacts, which are artifacts made in a chat, produce links that stay closed to outsiders even with that setting enabled. The button that creates these organization-only links is "Share & copy link."